**Verifying Zoom Phone webhook signatures**

Webhook signature verification in a Zoom Phone integration relies on a Secret Token, which Zoom Marketplace shows under Features, then Event Subscriptions. Storing that token in the app's `.env` file is recommended, though not marked as required, by the Zoom Phone skill of the Zoom plugin for Claude (partner-built, in anthropics/knowledge-work-plugins). The skill's reference gives two possible names for the variable: `ZOOM_WEBHOOK_SECRET` or `WEBHOOK_SECRET_TOKEN`.

```
# Secret Token from Event Subscriptions
WEBHOOK_SECRET_TOKEN=
```